`BetaAnalyticsPluginActivity` is an object in the beta organization Analytics API of the Claude platform that reports per-plugin install and invocation activity for a given day. The activity can be grouped along a dimension taken from `BetaAnalyticsPluginGroupBy`, an enumeration whose values are `"product"`, `"rbac_group_id"` and `"user_id"`.

```
BetaAnalyticsPluginActivity object
BetaAnalyticsPluginGroupBy = "product" or "rbac_group_id" or "user_id"
```